In the Claude marketplace on claude.com, the developer tier called Verified marks plugins whose developers have had their identity verified by Anthropic. One plugin that carries this tier is credited to Lex from SigmaStudioz. That plugin appears in the marketplace under the title "What If the Odds-Maker Built This".